Every few weeks, someone at a translation agency asks Bettina, an Owner of the agency's Claude organization, for a copy of their own conversations. She has been passing the requests to the Primary Owner, whose download covers the whole company when only one person's chats are wanted.

Claude has a setting for this. Owners and Primary Owners can let users export their own chats without exporting the whole organization. Bettina goes to the "Data management" section and turns on "Allow members to export their own data." Although the full organization data export is limited to Primary Owners of Team and Enterprise plans, this setting is one an Owner can change herself. Each translator can then export their own chats.